**Allowed** and **Default** are the two dropdown menus under **Inference geo** in the Claude Console. They set which geographies a workspace may use for model inference and which one serves as the fallback.

1. Open `platform.claude.com/data-controls/residency`, the Data residency page. If **Data controls** opens, find its **Data residency** section.
2. Pick the workspace from the menu beside the **Data residency** heading.
3. Choose values in **Allowed** and **Default**.
4. Click **Save**, then **Confirm**.

Missing or disabled menus may mean the user's role does not allow the change, in which case an organization admin makes it. On Claude Models on Google Cloud (Anthropic managed), both settings are read-only.